Keeping files alive across a paused turn takes one extra argument in the Claude Messages API. Consider a request using the code execution server tool that stops with `stop_reason` `pause_turn` because the server-side loop hit its iteration limit. A continuation that only appends the assistant content gets a new container, and whatever files the turn had so far are gone. To keep them, check whether the paused response includes a `container` and return its ID, which in the Python SDK is written `container=response.container.id` on the next `client.messages.create` call.